**Bash command output files in the Claude Code sandbox**

Bash command output files were handled differently for sandboxed commands from Claude Code 2.1.251, released August 28, 2026. The release altered both how these files are created and how they are read back when commands run in the sandbox. The purpose was to ensure that a sandboxed command could neither redirect the files nor replace them.